`restriction` is one type of enforcement action that can appear in the `enforcement_actions` array of a Claude API user profile. It means Anthropic has limited how it serves the end user until the action is resolved, and the end user may still be served in part. The action's `id` has the form `enac_...` and stays stable while the action is open. Its `expires_at` gives the time it ends on its own. That field is `null` when there is no end date, and it is always `null` when `reason` is `account_compromise`.